"Keep every Claude session on-brand" is the tagline of a plugin aimed at people who want Claude's output to follow their brand. According to its listing, the plugin supplies Claude with material such as brand voices, audiences and style guides. That plugin is Jasper, and it appears among the plugins in the Claude Marketplace on claude.com.